A property-management firm lets its agent draft tenant notices freely but wants a person to sign off before certain tool calls run. In testing, those calls execute immediately, and one that a policy denied ran as well. The firm's worker, the process that executes the agent's tool calls, was written with the official SDK some time ago and never rebuilt.

The SDK version explains it. A worker built on an earlier version runs every tool call as soon as it arrives, so it neither waits for approval nor respects a denial.

For production use with a self-hosted Claude Managed Agents server, an SDK worker should be built on the latest version of the SDK. That version's worker waits for approval before it runs a tool call that needs it, and it never runs a call that a policy denies.